Cache prefix order in Claude prompt caching is fixed as `tools`, then `system`, then `messages`. These three parts of a Messages API request form a hierarchy in which every level builds on those before it. The `system` level rests on `tools`, and the `messages` level rests on `tools` and `system` together. A prefix that ends at a `cache_control` breakpoint inside `messages` thus takes in the tool definitions and the system prompt ahead of it.